`api.anthropic.com`, when called with an API key, belongs to neither Claude Models on Google Cloud (Anthropic managed) nor Claude Models on Google Cloud (Google managed). Such calls can be moved from the existing Anthropic organization. The destination for that move is the Anthropic managed offering, which uses the same request format as the Claude API.